The search strings for auditing `limited` sandboxes in Claude Managed Agents (beta) fall into three groups, one per credential type:

- API keys and Claude Code routine tokens: `ANTHROPIC_API_KEY`, `sk-ant-`, `claude_code/routines`
- Claude API access tokens: `ANTHROPIC_AUTH_TOKEN`, `ANTHROPIC_PROFILE`, `fdrl_`
- Self-hosted worker credentials: `ANTHROPIC_ENVIRONMENT_KEY`, `ANTHROPIC_WORK_SECRET`

Search for all three groups. The Claude API restricts some calls from these sandboxes, and credentials other than API keys can fail on those calls too.